**Test cases for a Claude Enterprise Analytics API helper module (Python)**

These tests pin down three conventions of the Claude Enterprise Analytics API that a small helper module has to respect.

```python
from decimal import Decimal

def list_param(name, values):
    return "&".join(f"{name}[]={v}" for v in values)

def to_dollars(cents):
    return Decimal(cents) / 100

def model_key(model):
    return None if model == "no-model" else model

def test_list_param():
    assert list_param("products", ["chat", "claude_code"]) == \
        "products[]=chat&products[]=claude_code"

def test_to_dollars():
    assert to_dollars("41280.000000") == Decimal("412.80")

def test_model_key():
    assert model_key("no-model") is None
    assert model_key(None) is None
```

`test_list_param` checks bracket notation: a list is sent by repeating the parameter for each value. Whatever code sends the request must also attach the `anthropic-version` header each time, which deserves its own test at the HTTP layer.

The second test guards the unit. The API returns currency as a decimal string of cents, and `"41280.000000"` stands for $412.80 USD. Using `Decimal` avoids binary floating-point parsing, which should not be used where an amount might exceed several million dollars.

The last test covers cost and usage reports grouped by `model`. Some usage or cost is not attributed to any model, with code execution and some flat fees as examples, and those rows have `model: null`. Before November 1, 2026 (UTC), some of the same rows have `model: "no-model"` instead. The two values are to be treated alike, so `model_key` maps both to `None`. Fixtures for these rows should include one with `context_window: null`, because rows without a model can lack that value too.